**Q: A few of us work out of a Slack group DM instead of a proper channel. I tried attaching our Claude Tag Bundle to it through the API and got an error. Did I do something wrong?**

The destination is the problem. A Slack group direct message takes no Claude Tag Bundle, and the Attach Bundle endpoint answers such a request with a 400. That endpoint, part of the Claude platform's beta organization API, is:

```
POST /v1/organizations/claude_tag/bundles/{bundle_id}/targets
```

It attaches a Bundle to a Slack channel or a Slack workspace, and that channel or workspace must already be set up, since attaching never sets a channel up.